Five skills divide up the work of building Base44 apps with Claude. Project work through the command line belongs to `base44-cli`. Connecting a coding agent to the Base44 sandbox is handled by `base44-remote-dev`, while `base44-sandbox` covers developing inside Base44's cloud sandbox. Communicating with base44 services falls to `base44-sdk`, and production issues go to `base44-troubleshooter`. All five come in the Base44 plugin, listed in the Claude plugin marketplace.